The message `This organization doesn't allow signing in without an API key` can appear when someone runs `ant auth login --profile admin --admin` to get a token for Claude Platform's Admin API. The remedy is to rerun the sign-in commands with a different flag, accepting one limit: the new token administers the organization but cannot be used to call Claude. The replacement for `--admin` is `--scope "org:admin"`:

```bash
ant auth login --profile admin --scope "org:admin"
```